**Having Claude read the charts in a PDF**

Whether Claude analyzes a chart inside a PDF comes down to length. A 60-page report gets analysis of its charts, graphics and images along with its text, because it's within the 100-page threshold. A 300-page report falls in the range of 101 to 1000 pages, where only text is processed and visuals go unanalyzed. That split at 100 pages is how Claude's PDF processing works.